**Is ZDR all-or-nothing once an organization adopts threads?**

*Several teams share our Claude Platform organization, and one wants message threads for a coding agent. I don't understand how far that choice reaches.*

It reaches only the threaded requests. Message threads are a beta Messages API feature that keeps a conversation on the server, so later turns send just the new messages. Using them does not affect your use of other features that are eligible for zero data retention (ZDR).

The thread requests themselves, meaning `/v1/messages` with `thread`, are not ZDR eligible. For those, the API holds the conversation, system prompt and tools encrypted in memory, never writes them to durable storage, and deletes them no more than 1 hour after the thread's last use.